**Over time I've installed a pile of MCP servers and Claude Code plugins, and I suspect some are dead. Does KitScout have anything for auditing them?**

Yes, that is the job of `check-my-stack`, one of three skills in the KitScout plugin on the Claude Marketplace. According to its description, the skill goes through the user's installed agent tools, meaning MCP servers and Claude Code plugins. It looks for tools that fail to connect on the user's machine, and also for tools that are archived, deprecated, renamed, abandoned or down. The skill then suggests replacements. KitScout's listing says the plugin checks existing tools when the user asks for it.